The developer of a recipe-planning app has a shared HTTP helper that sends `anthropic-version` and the API key on each call to the Claude API. She now wants the same helper to create agents and start sessions on Claude Managed Agents, and she suspects those two headers are not enough.

She is right. Managed Agents is in beta, and its endpoints require one more header:

```
anthropic-beta: managed-agents-2026-04-01
```

Her helper must add it explicitly, or she can switch to the Python or TypeScript SDK, which sets it automatically for every call under `client.beta.agents`, `client.beta.environments`, `client.beta.sessions`, `client.beta.vaults`, `client.beta.deployments` and `client.beta.deployment_runs` (TypeScript spells the last one `deploymentRuns`). Memory store endpoints are the exception, because they use `agent-memory-2026-07-22` instead.